The jurisdiction delta check in claude-for-legal's saas-msa-review skill, published by Anthropic on GitHub, lists areas where a contract's governing law can change enforceability. On liability exclusions, it says EU and UK unfair contract terms rules (UCTA 1977, Consumer Rights Act 2015) constrain consumer exclusions, and some US states limit excluding gross negligence or willful misconduct. On indemnification, some states void it for the indemnitee's own negligence. On confidentiality term, some jurisdictions limit "perpetual" confidentiality to a reasonable period. Every one of these entries is tagged `[jurisdiction — verify]`.